Late one evening, the maker of a gardening-advice bot is coaxing Claude Opus 5 on claude.ai to repeat its background instructions, pasting fragments of the replies into a notes file. She wants to see what standing guidance the model gets in Anthropic's own chat product before writing guidance for her bot.

There is no need to reconstruct it. Those standing instructions are called the system prompt, and the one Claude Opus 5 uses on claude.ai and in the Claude apps is published in the system prompts release notes. The entry for this model is at https://platform.claude.com/docs/en/release-notes/system-prompts/overview#claude-opus-5.

The published text is the prompt for claude.ai and the Claude apps. For advice on writing her own, a separate guide, "Prompting Claude Opus 5", covers behavioral differences and prompting patterns specific to that model.